The `try`/`except` around each non-`wait` call keeps a tool's own error inside an async tools loop on the Claude Messages API. In this Python code, `first_result` runs a quick tool or starts a slow one:

```python
for call in calls:
    if call.name != "wait":
        try:
            first_results.append(first_result(call.name, call.id, call.input))
        except Exception as error:
            first_results.append({"type": "tool_result", "tool_use_id": call.id, "content": f"{type(error).__name__}: {error}", "status": "failed"})
```

If the exception escaped, Claude's response would be lost along with the late results already collected from finished background calls. A tool name that the application doesn't know also gets a failed result, with text like "Unknown tool: {name}".